Hosts and participants begin the same way in the React Native wrapper for the Zoom Meeting SDK: both call `initSDK(jwtToken)` with a Meeting SDK JWT. What separates them is the second call. A participant continues with `joinMeeting(meetingNumber, password)`, which involves no ZAK token, whereas a host passes a ZAK token in `startMeeting(zoomAccessToken=ZAK, meetingNumber)`. The Zoom plugin, found under `partner-built/zoom-plugin` in `anthropics/knowledge-work-plugins`, names this second sequence "Host start".